**KMS encryption and decryption go through S3 only**

The verify, transcripts and review roles can generate data keys and decrypt with the bucket's KMS key only by way of S3. This holds in the Terraform setup file for a customer-held Amazon S3 bucket under Claude Platform's Enterprise Frontier Safeguards (EFS). Each role's grant of `kms:GenerateDataKey` and `kms:Decrypt` targets `aws_kms_key.retention.arn` and is bound by this condition:

```hcl
Condition = { StringEquals = { "kms:ViaService" = local.s3_via_service } }
```

All three policies label the statement `EncryptAndDecryptThroughS3`.